**Work that can run outside an organization's shared environments**

An Owner who has disabled personal environments for Claude Code cloud sessions, an option on Team and Enterprise plans, shouldn't assume that every workload now lands in the organization's shared environments. Projects without a selected environment are an exception, and so are Cowork and Code Review. These can keep running in built-in environments that Anthropic manages, even with **Allow members to create personal environments** switched off.